Something in Priyanka's support chatbot keeps preventing cached prompts from being reused between turns. She has been saving consecutive request bodies to files and comparing them by eye, without finding the difference.

The Claude Messages API (`POST /v1/messages`) can run that comparison through the optional `diagnostics` parameter. She sets `diagnostics.previous_message_id`, a string of at most 256 characters, to the `id` (it looks like `msg_...`) from her client's previous `/v1/messages` response. The server compares that request's prompt fingerprint with the current one. When the prompt-cache prefix could not be reused, the response includes `diagnostics.cache_miss_reason`, which explains the divergence.

The first turn has no earlier message, so she opts in with `null`:

```json
{"diagnostics": {"previous_message_id": null}}
```

Later turns carry the real ID in place of `msg_...`:

```json
{"diagnostics": {"previous_message_id": "msg_..."}}
```